Success today tells you little about whether a restricted Claude API request can stay in sandbox code. A script that unpauses a deployment from the sandbox may work before December 14, 2026 and possibly for a while afterward, since errors that aren't marked "already fails" reach sandboxes in stages from that date. Move the call out of the sandbox without waiting for a failure. This schedule governs `limited` cloud sandboxes in Claude Managed Agents, which is in beta.